A language-tutoring product lets teachers put away a finished practice session. The designer assumed this would work like an email folder, with a "restore" link for sessions a student wants to pick up again.

Claude Managed Agents has two operations for retiring a session, both in the SDK's beta namespace, and neither can be undone:

```
client.beta.sessions.archive(sessionId)
client.beta.sessions.delete(sessionId)
```

Archiving makes the session read-only, and there is no unarchive, so an archived practice session cannot be made writable again. Deleting is permanent. A "restore" link cannot be built on either call.

If teachers only want a shorter list, the product can hide sessions in its own interface and leave them in place on the platform, where they also remain the debugging record in the Console session viewer. The two calls should run only when someone explicitly asks for that outcome, knowing it is final.